**When a failed MCP tool call looks like a success**

A tool built with version 2 of the MCP Python SDK can report a problem in words and still appear to have worked. This happens when the function returns its error text as a normal value:

```python
return {"error": "..."}
```

The message is sent, but the result's `isError` field, which is true for a failed call, doesn't get set to true. To have each problem flagged as a failure and explained to Claude at once, the tool should raise an error at every point where it can go wrong, using the class from `mcp.server.mcpserver.exceptions`:

```python
raise ToolError("...")
```